**Schema violations on Claude Sonnet-class models**

Claude Sonnet-class models and up very rarely violated the schema in calls to presentation tools (UI components exposed as tools), according to Anthropic's evals reported in its September 2, 2026 commerce agents guide. The finding matters when a tool definition carries this setting, which removes server-side buffering and the schema guarantee that comes with it:

```
eager_input_streaming: true
```

Rare does not mean absent, so the authors, Ali Shazal and Matthew Koen, still advise wrapping the call in a retry for the cases where a violation slips through.